Working with evidence and exporting results are covered by five tools in CiteLLM, a PDF verification connector listed in the Claude marketplace. The evidence pair is `citellm_review_evidence` and `citellm_validate_evidence`, while the three export tools are `citellm_export_pdf`, `citellm_export_report` and `citellm_export_xlsx`. Beyond that group, the connector includes two tools named for templates, `citellm_list_templates` and `citellm_save_template`, along with `citellm_usage`.